Twenty of tau2-bench's 50 airline tasks make up the demo set, a cut made to save time. The IDs, passed with the `--task-ids` flag, are `0 1 2 6 8 9 10 11 14 15 16 17 18 19 20 22 31 33 41 42`. Difficulty was measured by how often a Haiku baseline passed each task over 3 trials, and the subset is stratified on that ranking; the sweep's Haiku model is `claude-haiku-4-5`. The list is the one that the eval-audit-and-sweep skill specifies for the demo of Anthropic's Picking the Right Model workshop.